**`"registryType": "oci"` in `server.json`**

`"registryType": "oci"` identifies a Docker/OCI image as the package for an MCP server in the MCP Registry, which is currently in preview. The entry sits in the `packages` array of `server.json`, the server's metadata file, next to an `identifier` holding the image reference and a `transport` object. In this example the image lives on Docker Hub and the transport type is `stdio`:

```json
"packages": [
  {
    "registryType": "oci",
    "identifier": "docker.io/yourusername/kubernetes-manager-mcp:1.0.0",
    "transport": {
      "type": "stdio"
    }
  }
]
```